Builds for a library's reading-list recommender install from a lockfile, and its manifest requests the Claude Python SDK with a bracketed option, `anthropic[vertex]`. Moving to `anthropic` 1.x, the developer has two doubts: whether the bracketed name was renamed, and what to do about the locked versions.

The bracketed options, called extras, carry over untouched. `anthropic[bedrock]`, `anthropic[vertex]` and `anthropic[aiohttp]` are spelled the same in 1.x, so only the version part of the line changes:

```
anthropic[vertex]>=1,<2
```

The lockfile then has to be regenerated with the tool the project already uses. This recommender has a `uv.lock`, so the command is:

```
uv lock
```

A Poetry project would run `poetry lock`, a project that compiles its requirements would run `pip-compile`, and a Pipenv project would run `pipenv lock`.